osCommerce (PHP 5, about 44,000 lines of PHP) was moved toward Python and FastAPI in a trial of Anthropic's code-modernization plugin for Claude Code. The plugin produced 97 business rules (26 critical) and a six-phase plan. For the first slice, the product page, 17,957 tests passed and 17,727 comparison cases against the real PHP files were identical. The architecture review found two high-severity problems, expired specials still being shown and a page request holding a database write lock, and both were fixed. An independent verification said PROVEN, with 14 new inputs matching the real PHP.